**One ordering that satisfies a placement rule and protects the cache**

Two constraints apply when a system instruction is added partway through a Claude API conversation. The placement rule says such a mid-conversation system message follows a user turn, and prompt caching benefits when earlier content stays byte-for-byte unchanged. Appending the user's message and then the system entries meets both. In Anthropic's Python example of an orchestration mode (a session-level switch for subagent fan-out), the method that applies this order is `turn` on `ModeAgent`. Not every model and platform accepts these messages.

```python
def turn(self, user_input: str) -> str:
    self.messages.append({"role": "user", "content": user_input})
    self.messages.extend(self._due_system_messages())
```